**Q: Long Managed Agents session, and the events call only gave me part of it. Do I ask for page=2, or decode that `next_page` string somehow?**

Neither. In the Claude Managed Agents beta, the `next_page` value returned by List Events is an opaque cursor, so you pass it back unchanged as the `page` query parameter. `page` takes that cursor string and is not a page number. If a response ends with `"next_page": "page_MjAyNS0wNS0xNFQwMDowMDowMFo="`, store that value in `NEXT_PAGE` and make the next request on the Claude API like this:

```bash
curl "https://api.anthropic.com/v1/sessions/$SESSION_ID/events?page=$NEXT_PAGE" \
    -H 'anthropic-version: 2026-10-21' \
    -H 'anthropic-beta: managed-agents-2026-04-01' \
    -H "Authorization: Bearer $ANTHROPIC_API_KEY"
```

Repeat with each new cursor until `next_page` comes back null, which means that no more results remain.